Analyzing complex geological surveys and generating code for system migrations are two of the diverse jobs for which one carbon removal company uses an AI model. It evaluated several models and settled on Claude. Its Head of Product, Kevin Niparko, said Claude gave consistently accurate answers without the long waits the company had seen with other models, and he summed this up as "the optimal balance of intelligence and speed." The company, the subject of an Anthropic case study, is Charm Industrial.